**My understanding is that the Lovable connector for Claude has just two database tools. Can you confirm and name them?**

That is correct. The Lovable MCP Server, listed as the Lovable connector in the Claude marketplace, has two database tools: `get_database_status` and `enable_database`. As the names show, one concerns the database's status and the other concerns enabling it. No other tool in the server's list has "database" in its name. The remaining tools deal with the account, workspaces, projects, visibility, messages, files, diffs, edits and knowledge, in support of creating, iterating on, inspecting and deploying Lovable projects.